Norwegian Bank Investment Management (NBIM), which manages Norway's sovereign wealth fund, recorded more than 350,000 conversations in Claude within the first year of its deployment despite having only 700 users, according to Anthropic's financial services guide to building autonomous AI agents. The guide also reports that more than 65,000 projects and more than 172,000 files were created across the organization, for uses running from investment analysis to HR support.